**An idle Sunday leaves no entry**

If a workspace sent nothing to Claude on Sunday, the legacy Usage and Cost API still returned Sunday's time bucket in its oldest-first list, where `results` entries mixed dimensions with metrics. The Usage and Cost Analytics API (beta) returns nothing for that workspace and day, as combinations lacking usage or cost get no row. Position in the list reflects the `order_by` ranking. Dates come from each row's `starting_at` and `ending_at`, dimensions from `group`, and numbers from `usage` or `cost`.